**Deleting a Skill on Claude Platform on AWS**

*We use Claude Platform on AWS. I figured deleting a Skill was the same call to `api.anthropic.com` with a bearer API key. Is it?*

The method and the `/v1/skills/$SKILL_ID` path match, but the host and authentication differ. On Claude Platform on AWS, the Delete Skill request goes to a regional host and is signed with SigV4, the AWS request-signing scheme that curl enables through `--aws-sigv4`:

```bash
curl https://aws-external-anthropic.$AWS_REGION.api.aws/v1/skills/$SKILL_ID \
    -X DELETE \
    -H 'anthropic-version: 2026-10-21' \
    --aws-sigv4 "aws:amz:$AWS_REGION:aws-external-anthropic" \
    --user "$AWS_ACCESS_KEY_ID:$AWS_SECRET_ACCESS_KEY" \
    -H "x-amz-security-token: $AWS_SESSION_TOKEN" \
    -H "anthropic-workspace-id: $ANTHROPIC_AWS_WORKSPACE_ID"
```

Your AWS access key ID and secret access key go in `--user`, the session token goes in `x-amz-security-token`, and the workspace is named by the `anthropic-workspace-id` header. The region appears in both the hostname and the signing string.